**Getting readable hints out of an escape-room agent**

An escape-room operator wants hints written by a Claude Managed Agents session to appear on the game master's terminal. The Go program currently dumps whole event structures, and the sentences are buried among other session activity.

The agent's text arrives in one event type. While tailing the session (reading live events from the stream that `client.Beta.Sessions.Events.StreamEvents` returns), convert each event with `event.AsAny()` and match `anthropic.BetaManagedAgentsAgentMessageEvent` in a type switch.

```go
for stream.Next() {
    event := stream.Current()
    switch event := event.AsAny().(type) {
    case anthropic.BetaManagedAgentsAgentMessageEvent:
        for _, block := range event.Content {
            fmt.Print(block.Text)
        }
    }
}
if err := stream.Err(); err != nil {
    panic(err)
}
```

In the Go SDK the message's `event.Content` holds blocks, so loop over them and print each `block.Text`. After a reconnect, skip event IDs already found in the listed history before reaching the switch.